The Compliance API on Claude Platform must be on for you to read Access Transparency events, the `anthropic_access` records of someone at Anthropic viewing your data. Turning the Compliance API off doesn't stop those events: Anthropic keeps recording them, and you can read them once you turn it back on. Your organization's other activity isn't recorded while it's off, and that activity can't be recovered later.